Every Friday, a revenue operations analyst named Kofi copies account details out of the CRM and pastes them into Claude Cowork by hand. He wishes Cowork could read the data where it lives, but he wants a say in what it can reach.

Connectors solve this. A connector links Claude Cowork to one of his tools so that Cowork works directly with that system. Kofi stays in charge, since the user controls permissions and access.

He sets them up in Cowork by going to Customize → Connectors. For a renewal risk audit, which scores upcoming renewals on usage, sentiment, and open commitments, he would connect Salesforce for the renewal book and Gong for call sentiment. Zendesk is an optional addition for support tickets and is set up as a custom connector.